A rating such as ●●○ never stands alone in this comparison table: it is printed next to the number behind it, as in the sample cell "●●○ $45B". Companies run across the columns, and dimensions like scale, growth and margins run down the rows, so a reader sees both the score out of three dots and the real value. The format belongs to Step 7, comparative analysis, of the competitive-analysis skill in Anthropic's anthropics/financial-services repository.